Envelope encryption is the scheme that Anthropic's customer-managed encryption keys (CMEK) are built on. It has two layers. Anthropic encrypts your stored data with data keys, and your own key encrypts those data keys, an operation called wrapping. Whenever Anthropic needs to write or read that stored data, it sends a request to your key management service (KMS) to wrap or unwrap the data key involved.